**Q: My webhook handler runs the whole agent before responding, and I'm seeing `lastError: "timeout"`. Which MCP parameter raises the limit?**

None exists. In SEP-3415, the MCP Events Extension (created 2026-10-05, Final), how long the server waits for your response is a server implementation detail and not a protocol parameter. A timeout on the order of 5 seconds is common. When the wait runs out, the server treats the attempt as failed with `lastError: "timeout"` and retries it.

Restructure the handler instead. Endpoints SHOULD respond quickly: durably accept the event by persisting or enqueueing it, return `2xx`, and do heavier processing, such as your agent run, asynchronously. Keep that order, because `2xx` tells the server it needn't retry, so the event should be stored or forwarded before you send it.